**`stop_sequences=["</summary>"]` paired with summary tags**

`stop_sequences=["</summary>"]` tells the Messages API to stop generating as soon as Claude completes its summary. In the Claude Cookbook guide "Summarization with Claude" (August 2024), it works together with a prompt line asking `claude-sonnet-5-5` to wrap its entire summary in `<summary></summary>` tags. The stop sequence trims the closing tag from the reply. Python code then discards the opening tag and whatever precedes it, using a helper, `get_text`, that yields the response text:

```python
response = client.messages.create(
    model="claude-sonnet-5-5",
    max_tokens=max_tokens,
    system="You are a legal analyst known for highly accurate and detailed summaries of legal documents.",
    messages=[{"role": "user", "content": prompt}],
    stop_sequences=["</summary>"],
)
summary = get_text(response).split("<summary>", 1)[-1].strip()
```